For authoritative rules on how MCP clients find OAuth 2.0 protected resource metadata, the current Model Context Protocol specification and its changelog are the places to look. The design history behind aligning that behavior with RFC 9728 lives in a separate, finalized Standards Track proposal that sunishsheth2009 created on 2025-07-16 in pull request #985. That document is SEP-985, "Align OAuth 2.0 Protected Resource Metadata with RFC 9728." Being Final, it records what was accepted and is not updated when the protocol later changes.